**KeyError on Monday, TypeError on Tuesday**

A podcast network's Python script lists sponsor decks uploaded to Claude Enterprise with their classifications. It dies on some records with a missing key and on others with a `None` value.

Both crashes have one meaning. When the Compliance API leaves out `purview_sensitivity_labels` or returns it as `null`, Anthropic recorded no answer about that file's Microsoft Purview sensitivity labels. Causes include an upload made before labels were on, some ways of adding a file, and an organization that doesn't get labels (the feature is in beta, and organizations with zero data retention are among those excluded).

```python
field = file.get("purview_sensitivity_labels")
status = "no answer recorded" if field is None else field["type"]
```

The wording of that fallback matters. A file without the field can still have a label, so "unlabeled" would be a wrong thing to print.